Calling an external API, working with a database and storing user preferences are the three needs that lead to one particular Zoom Team Chat sample. For any of them, the Zoom plugin for Claude names Zoom's unsplash-chatbot in its sample selection guide. That Node.js sample, rated Intermediate by the plugin, lives at https://github.com/zoom/unsplash-chatbot.